**Q: My Claude-made widget has the wrong daily goal. Do I have to rebuild it from scratch?**

No. Custom widgets in Claude for iOS (beta on Pro, Max, and Ultra) can be edited. Go back to the chat where you made it and say something like "Set the goal to 10." Alternatively, open the widget in Artifacts and type the change in the box at the bottom, which begins a new chat. A widget that fails to load may offer "Fix with Claude."

The new version normally installs itself. If it needs more access, or changes a widget whose content comes from a scheduled task or a chat, the widget shows "Update." Tap that, then tap "Allow" or "Update" in the Claude app.